**Troubleshooting: updating a financial model after earnings with Claude**

This workflow uses Claude Cowork for the earnings check, Claude for Excel for cell edits and Claude for PowerPoint for the slide.

**Claude Cowork isn't pulling the earnings release or call transcript.**
Confirm that the S&P Global connector is enabled. Both documents reach Claude through that connector, and the workflow requires it.

**Cowork has no model to compare against, or there is nowhere to make the edits.**
Go through the rest of the setup. The portfolio folder containing the model has to be attached in Cowork, and the Claude for Excel and PowerPoint add-in has to be installed for the cell edits and slide builds.

**You keep scrolling through the Cowork chat to find what to change.**
Before leaving Cowork, ask for a single paragraph that summarizes the findings with cell references. Open the workbook and paste that paragraph into the Claude for Excel sidebar.

**You want to verify a flagged cell.**
Click the cell reference in the Claude for Excel sidebar. If Claude has flagged Assumptions!C7, the click makes Excel jump to it. Look at the number yourself before you agree to change anything.

**You are about to retype the whole earnings story in PowerPoint.**
That isn't needed. The conversation from Claude for Excel continues in Claude for PowerPoint, so Claude knows which cells you changed when you open the deck. Skip the recap of the results and the thesis, and say "build me the page."